Running a conversation turn and running the extraction that follows the turn are assigned to models separately in the reference commerce agents of anthropics/commerce-agents. For the post-turn extraction, the setting is `memory_model`. For the turn loop itself (`ShoppingAgent.stream_turn` or `MerchantAgent.stream_turn`), the setting is `model`. Both fields belong to `BaseAgentConfig`, which sits in `commerce_common/config.py`.